**Walkthrough: replacing an `ant` CLI worker container with a new one**

An operator runs one self-hosted worker for Claude Managed Agents (beta), using the `ant` CLI in Docker, and wants to move it to a fresh Linux host.

She begins with the two requirements for a clean stop. SIGTERM and SIGINT must cancel the worker, which the CLI arranges without her help. The worker must also get time after SIGTERM to end an in-flight tool call and upload changed files to a memory store. Docker's default leaves 10 seconds before SIGKILL, but her container was started with `--stop-timeout 60` on `docker run`. A Python worker would take `--stop-timeout 210`, and an orchestrator would take the matching seconds as its termination grace period.

She sends SIGTERM. The CLI cancels the running tool call, posts its error result, and marks the work item `stopped`.

For a few minutes no worker is running. A session created in that gap waits in the queue without failing. She follows it through the work queue statistics: `depth` shows items awaiting a claim, and `workers_polling` shows workers that polled in the last 30 seconds (`Depth` and `WorkersPolling` in C# and Go).

The new worker starts and claims the session, which has a memory store. Its log then shows `cannot create the memory store's folder` and `the worker host must make this mount path writable`. The worker's user has no permission to create directories under `/mnt/memory`, so she creates `/mnt/memory` and runs `chown` to give it to that user. On macOS she would have used that system's own host preparation steps.